**We just heard about Grain for Claude. What kinds of things would I actually ask it to do?**

Grain is a meeting capture and transcription tool in the Claude marketplace, and its listing offers example prompts that show typical uses. One drafts a client proposal: "Draft a proposal for AcmeCo using context from every call we've had with them." Another covers research: "What pain points came up most across our user interviews this month?" A third helps with catching up: "Summarize the team meetings I missed this week and flag anything I should weigh in on." In each case Claude works from meeting material that Grain has captured.